A developer building a podcast production assistant has written a long routing table in the prompt: send transcripts to one helper agent, fact checks to another, show notes to a third. Each new request type means another hand-written rule.

Claude's latest models orchestrate subagents natively. A subagent is a specialized helper agent that receives delegated work. These models can recognize when handing off part of a task would help, and they do so proactively, with no explicit instruction to delegate.

The developer's job is to make well-defined subagent tools available and describe each one in the tool definitions, for example explaining what the transcript helper and the fact-check helper do. After that, Anthropic's advice is to let Claude orchestrate naturally. It also advises watching for overuse, and adding guidance about when subagents are warranted if delegation becomes excessive.